**Q: What happens when Claude Tag hits a choice I didn't anticipate?**

The priorities you stated in your request help steer its judgment, so write down what you care about in a good response. Useful things to cover are the audience, the level of polish, anything to avoid, and the decisions Claude should bring back to you.

For instance: "This is for the leadership team, so keep it short and polished. Avoid speculating about causes. If two sources disagree on a number, bring that to me." You can't predict every fork in the work, but statements like these give Claude Tag something to weigh when it reaches one.